**How do I archive a Managed Agents session on Google Cloud?**

*We're on the Anthropic-managed Google Cloud setup. Where does the workspace go, and what do I authenticate with?*

On Google Cloud (Anthropic managed), the project and workspace ID are part of the URL at `claude.googleapis.com`, and the Archive Session path from the Managed Agents beta follows `/invoke`. The example authenticates with a bearer token printed by `gcloud` and sends an empty body with `Content-Length: 0`:

```bash
curl https://claude.googleapis.com/v1/projects/$ANTHROPIC_GOOGLE_CLOUD_PROJECT/locations/global/workspaces/$ANTHROPIC_GOOGLE_CLOUD_WORKSPACE_ID/invoke/v1/sessions/$SESSION_ID/archive \
    -X POST \
    -H 'Content-Length: 0' \
    -H 'anthropic-version: 2026-10-21' \
    -H 'anthropic-beta: managed-agents-2026-04-01' \
    -H "Authorization: Bearer $(gcloud auth application-default print-access-token)"
```

The location segment in that URL is `global`.